**Does a 403 from Managed Agents mean my API key is bad?**

*I've always treated 401 and 403 as the same "bad key" case. Should I split them?*

Split them, because Claude Managed Agents (beta) endpoints use them for different situations. A 401 with `authentication_error` is what you get when the API key is invalid or missing. In that case, confirm that a valid key is being sent, either in the `x-api-key` header or as `Authorization: Bearer <key>`.

A 403 with `permission_error` means the API key doesn't have permission for the operation you attempted. The question there is what the key may do. Both names appear in the inner `error.type` field of the JSON error body.